**Case study: getting a new colleague into Claude enterprise search**

Marcus joins a company and hears that Claude has a project for searching company knowledge, called enterprise search. He looks for it in his sidebar and finds nothing.

A teammate walks him through the checks for a missing project. The account must be on a Team or Enterprise plan, and his is on Enterprise. An Owner should also check that the feature is enabled for the organization. The project is enabled by default within Admin settings on those plans, but an Owner has to complete the initial setup before other members can use it. The Owner confirms that both conditions are met, so Marcus tries the remaining remedies, refreshing the browser and then signing out and back in. The "Ask {org name}" project appears under the company's name.

Clicking it starts a guided onboarding flow for connecting recommended services. Owners control which apps are connected to the project, yet each user still has to authenticate with those apps personally. Marcus signs in to Slack and Google, and he wants Microsoft 365 too, since more enabled connectors (the integrations with each service) give more comprehensive results.

The Microsoft 365 connector fails to connect. The things to verify are that an Owner has enabled it at the organization level, that Marcus has an active account with the service, that company policies don't block third-party integrations, and that he completed the authentication flow properly. If the problem persists after those checks, his next step is to contact his administrator or IT department.